Both the C++ path and the Blueprint path need a check when a developer wants to know whether an API of the Zoom Meeting SDK's Unreal wrapper is available. Confirming it in one of them covers only half of the recommended practice. The recommendation appears among the compatibility practices in "Unreal Versioning and Compatibility", a reference file of the partner-built Zoom plugin for Claude, stored under `skills/meeting-sdk/unreal` in anthropics/knowledge-work-plugins.